A developer building a TypeScript automation tool wants to run shell commands from her own code while limiting which sites and files they can touch.

The Anthropic Sandbox Runtime works as a library as well as a CLI. She imports `SandboxManager` and the `SandboxRuntimeConfig` type from `@anthropic-ai/sandbox-runtime`. `initialize` starts the proxy servers, `wrapWithSandbox` returns the command with restrictions applied, and `spawn` runs it.

```typescript
import {
  SandboxManager,
  type SandboxRuntimeConfig,
} from '@anthropic-ai/sandbox-runtime'
import { spawn } from 'child_process'

const config: SandboxRuntimeConfig = {
  network: {
    allowedDomains: ['example.com', 'api.github.com'],
    deniedDomains: [],
  },
  filesystem: {
    denyRead: ['~/.ssh'],
    allowWrite: ['.', '/tmp'],
    denyWrite: ['.env'],
  },
}

await SandboxManager.initialize(config)
const sandboxedCommand = await SandboxManager.wrapWithSandbox(
  'curl https://example.com',
)
const child = spawn(sandboxedCommand, { shell: true, stdio: 'inherit' })
```

She can call `await SandboxManager.reset()` once the child exits. That call is optional, because cleanup happens automatically on process exit.